**46 hours or 72 hours? I see both for Google Cloud Storage failures in Enterprise Frontier Safeguards and can't tell which is my deadline.**

Yours is about 46 hours, counted from the request. When Anthropic can't write Sealed Safety Data (encrypted prompts, responses, and model reasoning) to your Google Cloud Storage bucket, it retries. Restore the bucket within about 46 hours and keep each workspace on that bucket, or you can lose the data.

The other figure marks the end of Anthropic's attempts: it stops retrying by about 72 hours after the request and then deletes the data. Nobody can recover it, and it doesn't go to Anthropic-managed storage. Tell your Anthropic account team as soon as you notice a failure. Enterprise Frontier Safeguards is in beta.